**`ToolUseBlock.input()` doesn't exist in the Claude Java SDK**

*cannot find symbol: `input()` on `ToolUseBlock`. How am I supposed to read the arguments Claude sent?*

The non-beta `ToolUseBlock` and `ServerToolUseBlock` classes in the Claude API Java SDK have no `.input()` method. Use `._input()`, with the leading underscore, and convert the value. With `toolUse` as your block:

```java
toolUse._input().convert(Map.class)
toolUse._input().convert(MyInput.class)
```

The first form gives you a map. The second fills your own type, provided `MyInput` is a record or has `@JsonProperty` on its fields.

You may have seen `.input(MyInput.class)` in beta code. That method exists on `BetaToolUseBlock`, the type used with `client.beta().messages()`, and the two non-beta blocks lack it.